A technical writer has drafted a clean, well-organized explanation for a Claude skill about Zoom. It contains no code, says nothing about what tends to go wrong, and cites two personal blogs. Before submitting, he asks a colleague what reviewers will expect to see.

The colleague points to the skill format guidelines in the CONTRIBUTING.md of the Zoom plugin, in the GitHub repository anthropics/knowledge-work-plugins. Three of them concern content. Skills should include code examples, described as "Real, working code developers can use". They should document gotchas, which the guide defines as common mistakes and limitations. They should link to official sources, with Zoom documentation preferred.

His draft needs work on all three points: working examples added, the known mistakes and limitations written down, and the blog citations replaced with links to Zoom's documentation where it covers the topic.